# Reference: The 12 Sections of a Generated Protocol

A protocol produced by the clinical-trial-protocol skill (healthcare plugin, anthropics/healthcare repository) has 12 numbered sections. They are written in three waypoint files, the intermediate outputs that the skill stores under `waypoints/`, and later merged into `protocol_complete.md`.

**From Step 2, in `02_protocol_foundation.md`:**

```
# 1. STATEMENT OF COMPLIANCE
# 2. PROTOCOL SUMMARY
# 3. INTRODUCTION AND STUDY RATIONALE
# 4. STUDY OBJECTIVES AND ENDPOINTS
# 5. STUDY DESIGN
# 6. STUDY POPULATION
```

**From Step 3, in `03_protocol_intervention.md`:**

```
# 7. STUDY INTERVENTION
# 8. STUDY INTERVENTION DISCONTINUATION AND PARTICIPANT DISCONTINUATION/WITHDRAWAL
```

**From Step 4, in `04_protocol_operations.md`:**

```
# 9. STUDY ASSESSMENTS AND PROCEDURES
# 10. STATISTICAL CONSIDERATIONS
# 11. SUPPORTING DOCUMENTATION AND OPERATIONAL CONSIDERATIONS
# 12. REFERENCES
```

The foundation file therefore holds half of the headers, Sections 1-6. The intervention file holds two, Sections 7-8, and the operations file holds the remaining four, Sections 9-12. The skill's completion summary adds two annotations: Section 9 comes with AE/SAE (adverse event and serious adverse event) reporting, and Section 10 comes with the sample size.

This list doubles as a checklist. After the three files are concatenated in Step 5, the skill tells Claude to read `protocol_complete.md` and look for every one of these 12 headers. The same reading is meant to establish that the file can be read, that no content was dropped or cut off, and that the markdown formatting is preserved. Because each header belongs to one known waypoint file, an absent header also indicates which earlier step's output to inspect.